A warehouse system normalizes supplier part names using Claude Sonnet 4.6 on Amazon Bedrock (bedrock-runtime), with replies that skip reasoning. The team is moving to the offering called simply Amazon Bedrock and assumes that the same models can answer that way there.

The two lists differ. On Amazon Bedrock, turning off thinking through the Messages API is available for seven models: Claude Opus 5, Claude Opus 4.8, Claude Opus 4.7, Claude Sonnet 5.5, Claude Sonnet 5, Claude Haiku 5.5 and Claude Haiku 4.5. Claude Opus 4.6, Opus 4.5 and Sonnet 4.6 appear in the bedrock-runtime list but are absent from this one.

The team therefore picks one of the seven and sets `thinking.type` to match. Claude Haiku 5.5 and Claude Opus 5 use `disabled`, and Claude Sonnet 5.5 uses `between_tools`, all at `high` effort or lower.